Merchant agents are the internal agent type in Anthropic's Claude commerce agent blueprint, the counterpart to its customer-facing consumer agents. They run store operations so that merchants can question performance. Anthropic lists five skills for them:

- Sales analytics and insights
- Catalog and inventory management
- Promotions
- Campaign management
- Personalization and memory